**Planning for user consent when configuring Claude Desktop on 3P**

Several settings for Claude Models on Google Cloud (Anthropic managed), Anthropic's Claude API billed through Google Cloud, need the user's consent under one way of configuring Claude Desktop on 3P. They are the Google Cloud project ID (`inferenceAnthropicGoogleCloudProjectId`), the Claude workspace ID (`inferenceAnthropicGoogleCloudWorkspaceId`), the OAuth client ID for in-app Google sign-in (`inferenceVertexOAuthClientId`), and the two paths, `inferenceVertexCredentialsFile` for a credentials file and `inferenceCredentialHelper` for a helper script. The consent requirement applies when the configuration comes from a bootstrap server.